The memory tool in the Claude API lets Claude store and retrieve information across conversations through a memory file directory. Claude can create, read, update and delete files there, and the files persist between sessions, so knowledge builds up over time without all of it sitting in the context window. The tool operates client-side: Claude issues tool calls for memory operations, and the application executes them against a storage backend that the developer implements.